Retry handling for Delete project (Compliance API, Claude Enterprise only) follows an ordered list when the target is a project in claude.ai's new projects experience. After a call that doesn't return 200, apply the first rule that matches:

1. The response has an `x-should-retry: false` header: don't repeat the call.
2. The call timed out or returned a 5xx response: repeat it with backoff.
3. The response is 429: wait at least `retry-after` seconds, then repeat it, backing off if the 429 repeats.